**Dates and Times in the Zoom REST API**

The Zoom plugin is a partner-built Claude plugin in the GitHub repository anthropics/knowledge-work-plugins, meant for planning, building and debugging Zoom integrations. Its rest-api skill contains an API Architecture guide, which explains that the Zoom API writes times in ISO 8601 and uses two variants of it.

| Format | Meaning | Example |
|---|---|---|
| `yyyy-MM-ddTHH:mm:ssZ` | UTC time | `2025-03-15T10:00:00Z` |
| `yyyy-MM-ddTHH:mm:ss` | Local time, read with the `timezone` field | `2025-03-15T10:00:00` |

One letter separates the two. A trailing Z marks the value as UTC. A value without it is local time, and the `timezone` field says which place's clock is meant.

Both variants can set the time of a meeting. The local form pairs `start_time` with `timezone`:

```json
{
  "topic": "Team Meeting",
  "type": 2,
  "start_time": "2025-03-15T10:00:00",
  "timezone": "America/Los_Angeles",
  "duration": 60
}
```

The UTC form of the body keeps `topic`, `type` and `duration`, drops `timezone`, and sets `"start_time": "2025-03-15T17:00:00Z"`.

The choice is not open everywhere. The guide warns that some Report APIs accept only the UTC format, and it tells developers always to check the endpoint reference for the format an endpoint takes.

A third shape appears in query parameters. Some endpoints, the recordings list among them, want a date with no time of day, written as `YYYY-MM-DD`:

```bash
GET /v2/users/me/recordings?from=2025-01-01&to=2025-01-31
```